Dragging and dropping tasks or whole sections into a new order, having edits saved automatically, and seeing changes made through the CLI get synced: these are the capabilities of the task board in the dashboard of Anthropic's productivity plugin. The syncing works because the board watches for external changes. Its data is the same `TASKS.md` file used by the plugin's task-management skill, which the board both reads from and writes to.